**Q: I can't find a ride-service billing manual for Iowa Medicaid. My guess is that a broker handles it. Correct?**

That matches the state Medicaid scrape checklist (`STATES.md`) in the anthropics/healthcare fraud-detection skill. It records non-emergency medical transportation (NEMT, also written NET) as brokered in Iowa, with no fee-for-service manual for it. The checklist notes brokered transportation in South Carolina, Arkansas, Rhode Island, Delaware and the District of Columbia too. Of these, South Carolina and Delaware are likewise listed as having no NEMT manual, and Delaware's entry calls the service managed-care brokered. Alabama has a related gap: its provider manual contains no ambulance/NET billing chapter, so Alabama Admin Code 560-X-18 was used instead.